Fifteen kilobytes is the price of making a committed Claude app eval fully self-contained. By default, the repository lacks the script that produces the eval's `report.html`, since that script ships with the claude-api skill and not with the user's code. The remedy after `/claude-api build-eval` is to place a copy of it in the committed eval directory, where it brings no dependencies along. The file to copy is the lite report builder, `shared/evals/report/build-report-lite.mjs`.